**Detecting an unverified address at a Claude sign-in**

Code that waits for a `false` value to flag an unverified email address will never trigger in the sign-in with Claude beta. At sign-in, the signal is a missing claim, and the app handles that address as unverified. The claim is `email_verified`, whose only possible value is `true`, and it can appear only if the app requested the `email` scope. ID tokens from a refresh never include it, so its absence there shows nothing about verification.